**Our Managed Agents job runs overnight with nobody at the keyboard. Can I have the event loop approve whatever pauses so it keeps going?**

Don't do that. Under the `auto` permission policy in Claude Managed Agents, a tool call can pause for your approval, and your session event loop answers it. When no one is watching the run, the answer to send is `deny`.

Replying `allow` to every paused call is something your code should never do. For the overnight job, write the handler so that a paused call is denied whenever the run is unattended. If you use Anthropic's Go SDK, where Managed Agents is under `client.Beta`, the `auto` policy needs version 1.72.0 or later.